A podcast production tool uses a lead agent with two carefully limited helpers, one for show notes and one for chapter titles. After upgrading the team configuration, the developer wants the lead to keep using those two and never make up new helpers.

In Claude Managed Agents (beta), the older `coordinator` type delegates only to listed agents. The `multiagent_20261001` type also allows inline agents by default: agents the coordinator defines itself, running on its model with all its tools. To keep the earlier behavior when migrating, disable them under `subagents`. With dynamic workflows on (background runs of many agents), disable them under `workflows` too and list the same helpers there, since a run doesn't use the roster. In Python:

```python
multiagent = {
    "type": "multiagent_20261001",
    "subagents": {"type": "enabled",
                  "predefined_agents": [notes.id, chapters.id],
                  "inline_agents": {"type": "disabled"}},
    "workflows": {"type": "enabled",
                  "predefined_agents": [notes.id, chapters.id],
                  "inline_agents": {"type": "disabled"}},
}
```